**Tab skips the buttons on my Claude artifact in Safari. What now?**

*I'm trying to get around by keyboard, but Tab sails right past the buttons at the top of the artifact panel. Is it just me?*

It isn't just you. In Safari, Tab can skip buttons and links, and the fix is to press Option+Tab instead. This matters for Claude artifacts because Tab is how you reach an artifact in the conversation, move through the buttons in the panel's header, and continue into the artifact itself. If Tab jumps over a button or link during those steps in Safari, use Option+Tab. Where Tab already stops on everything you need, you can keep using it.